**Q: So in the Adjudicate stage of Anthropic's fraud-detection skill, the agents can knock a finding down but can't create new ones. Have I got that right?**

You have. In the workflow of the fraud-detection skill in anthropics/healthcare, Adjudicate may dismiss or downgrade a finding, and it may never add one.

Not every finding gets an agent, either. One agent is assigned per finding that requires judgment, meaning those from detectors D2, D4, D7 and D13, and that agent sets the finding's `status` and its `adjudication.reason`. Findings from the mechanical detectors are auto-confirmed. The findings themselves come from the earlier Detect stage, the deterministic sweep over the claims.